**My handler checks that the path starts with `/memories`. Am I safe now?**

*It's a one-line prefix test on each request from Claude's memory tool.*

Not yet. The path `/memories/../../secrets.env` passes that test, yet it can reach a file outside the `/memories` directory. This is a directory traversal attack: the `..` segments climb out of the intended folder. Because the memory tool is client-side and your application runs each file operation, blocking it is your responsibility.

Your implementation must validate every path in every command. Keep the prefix test, then resolve the path to its canonical form and verify that the result still lies within the memory directory. For `rename`, that means checking both `old_path` and `new_path`.